**In Claude Code, `/plugin` tells me a skills path "couldn't be checked", but `claude plugin list` says "Path not found". Do I have two different problems?**

That's one error worded two ways. Claude Code asked the operating system whether a plugin path exists and received an error other than "not found". The `/plugin` view names the path and the code the operating system returned:

```text
skills path couldn't be checked: /home/user/my-plugin/skills (ELOOP)
```

The `claude plugin list` command prints the same failure like this:

```text
Path not found: /home/user/my-plugin/skills (skills, ELOOP)
```

In both forms, the code in parentheses points to the cause. Here `ELOOP` means a symlink in the path points at itself or forms a loop.